An AWS IAM role appears as the creator in the example response to updating a Claude Managed Agents memory store (a container for agent memories) on Amazon Bedrock, a beta operation. The role is given by its `arn`, such as `arn:aws:iam::111122223333:role/ExampleRole`, its `role_id`, such as `AROAEXAMPLEID`, and `type: "role_actor"`, all inside the `created_by` field. In that same example, the value `{"type": "managed"}` sits in the field named `backend`.